**Reducing the default attack surface: the idea behind stage 1**

Anthropic's Claude Security plugin for Claude Code includes a skill called attack-surface-analysis, which is organized as a pipeline. Stage 1 of that pipeline is Default Attack Surface Reduction, defined in the file default-attack-surface-reduction.md in the anthropics/claude-plugins-official repository. It gives Claude five jobs in order: find code that the default configuration leaves reachable although no default functionality uses it, prove that reachability with a code trace, gate the code without changing default behavior at all, write a regression suite that tests the gates, and measure how much the attack surface shrank.

The reasoning rests on a contrast between two kinds of security output. A vulnerability report eliminates a single bug. A reachability gate, meaning a change that stops an attacker from reaching a piece of code, puts every bug in the gated code out of reach, and that includes bugs nobody has found yet. The stage therefore names its highest-leverage targets as complex code that can be moved from pre-authentication to post-authentication reachability, or from 0-click (no victim action needed) to 1-click.

This is why the stage describes itself as "Not a bug-hunting stage". Individual vulnerabilities that turn up during the work count as a byproduct rather than the goal. Two limits apply throughout: nothing belonging to the target is built or run, and Claude is told never to reach out to the internet for any reason.

A project's good name does not exempt it. According to the stage's instructions, even heavily audited, high-quality codebases ship code that is reachable by default and used by nothing in a default install, so Claude is told to assume the target has such code whatever its reputation.